**Q: I ship a README and a changelog with everything I build. A skill should have them too, shouldn't it?**

No, according to the skill-creator skill in Anthropic's financial-services GitHub repository. It says a skill, meaning a package of instructions and resources that extends Claude's capabilities, should contain only essential files that directly support its functionality. The guide lists README.md, INSTALLATION_GUIDE.md, QUICK_REFERENCE.md and CHANGELOG.md among the files not to create. Its reasoning is that a skill should hold only the information an AI agent needs to do the job at hand. Context about how the skill was created, setup and testing procedures, and user-facing documentation fall outside that, and the guide says extra documentation files add "clutter and confusion."